# What arrives ready and what waits for you in a Claude Desktop on 3P export

Claude Desktop on third-party (3P) can move a user's data between devices with an export to a zip file and an import, once an administrator has turned both on. The full export needs Claude Desktop 4.23118.0 or later, the same operating system, and the same organization on both devices. Part of what it carries works at once, and part needs a step from the user.

Chats and tasks belong to the first group, together with their attached files and output files. Memory moves as well, including project memory, with one exception: memory that was paused on the old device is written to the file but is not imported. Some app preferences come along too, for example keep-awake settings and prompt suggestions.

Projects belong to the second group. The user accepts each project's instructions on the project's page, and adds the project's folder again in order to use its files in Chat.

Saved skills, uploaded plugins, and scheduled tasks arrive turned off, and the user turns on the ones they want. A scheduled task should be turned off on the old device first, or it runs on both devices. Plugins that were uploaded in the **Code** tab on a version before 4.23118.0 are not carried at all and have to be uploaded again.

Local MCP servers that the user added also move, provided the organization allows them. The values of their environment variables arrive empty, so the user enters those values again on the new device.